Which is worse: a bug that hits every chat on its second turn, or one that hits one chat in ten around turn 30? A chess-coaching app on Claude Opus 5.5 has both. The first rewrites the system prompt with the player's updated rating. The second trims old game analyses in long lessons, and it draws louder complaints from heavy users.

Both are breaks in preserved thinking, the Claude API check that ties each `thinking` block to the system prompt, tools and messages that preceded it. One edit to an earlier turn invalidates every thinking block after it, so a conversation that breaks early loses more blocks than one that breaks late. Ranked by turns of reasoning lost, the cause that breaks every conversation at turn 2 comes before the one that breaks a tenth of them at turn 30. The rating rewrite is the first fix.